Aisha manages the front office of a three-person plumbing firm. The owner heard that Claude could help with month-end paperwork and asked her to find out how to get it running.

The setup for Claude for Small Business, Anthropic's package of connectors and ready-to-run workflows, has three steps. First, she toggles it on in Claude Cowork. Second, she connects the firm's tools; the package works with Intuit QuickBooks, PayPal, HubSpot, Canva, Docusign, Google Workspace, and Microsoft 365. Third, she picks the job that she wants done, which in her case is closing the month.

The workflows come ready to run, so the last step is a matter of choosing one. Aisha still approves before anything sends, posts, or pays.